The registration call succeeded, and now a farm cooperative is asking the developer of its crop-advice app what to run on its side. He has started drafting a provisioning script by hand.

Claude Platform supplies those files. After a customer's bucket for Enterprise Frontier Safeguards (EFS) is registered with the Admin API call `POST /v1/organizations/external_storage`, the vendor gets the customer's setup material from the Claude Console. The Console is part of this step even when the registration was done in code.

What he collects depends on the cooperative's cloud. For Amazon S3, it is the setup file and its commands, and he can review the file beforehand in the Amazon S3 setup files. For Google Cloud Storage, it is the Terraform file and commands. The cooperative runs them, confirms, and the developer then activates the bucket, after a 10-minute wait on Google Cloud Storage.